**Isolating a session without Claude Enterprise**

Organizations that connect Claude for Excel, PowerPoint, Word, or Outlook straight to a cloud provider (Amazon Bedrock, Google Cloud Vertex AI, Microsoft Foundry) or to an LLM gateway can still rebuild a session from their custom OpenTelemetry collector. The file involved is identified by `document.url`. Tool calls for each turn come from the same trace-ID walk used in Claude Enterprise, going from the root `agent.query` span to its `agent.tool_execution` descendants. In these direct-provider deployments of Claude for M365, the filter that picks out a single session's `agent.query` spans is `session.id`.